The Code w/ Claude 2026 session "Running every layer of two businesses with Claude Code" is described in its listing as a practical look at Claude as an operating system. The same description states that it is "Not a deep dive on one feature". Its scope is instead broad, following Claude Code across every function of two businesses.